Two mid-session adjustments put the Claude API prompt cache at risk when made the obvious way: replacing the text in `system`, and switching effort at the top level of the request. Either one can restart the cache. Each has a substitute that adds to the conversation without altering what came before. For new instructions, send a mid-conversation system message. For a different amount of effort, use per-message effort.